Two release timetables govern new Claude features on AWS. The Amazon Bedrock release schedule applies to the AWS-operated offerings, `bedrock-mantle` and `bedrock-runtime`. The other timetable tracks the Claude API, with features usually arriving on the same day and some feature limitations in place. That second pattern belongs to Claude Platform on AWS, the offering Anthropic operates.